`REVIEW-CYCLE-INCOMPLETE` is printed by the Claude Cookbook's scheduled repository reviewer notebook (Claude Agent SDK, Python) in more cases than a caught `ResultError`. After a run returns, the notebook also prints it when the result subtype is not "success", the `session_id` is None, or the structured payload is empty, and then raises a `RuntimeError`.

```python
if second.subtype != "success" or second.session_id is None or not second.payload:
    print(f"REVIEW-CYCLE-INCOMPLETE stage=run-2 subtype={second.subtype}")
    raise RuntimeError("run 2 did not complete")
```

The payload is the run's structured output, which holds the verdict and findings.